A Java backend for a fitness coaching app assembles each member's question with a builder chain that sets a role and then content. On v3 of the Claude API's Java SDK, the builder method is gone.

`MessageParam`, a single class in v2, is now a union of three classes for user, assistant and system messages, and `BetaMessageParam` changed in the same way. Both `MessageParam.builder()` and `toBuilder()` were removed in favor of the factory methods `ofUser`, `ofAssistant` and `ofSystem`:

```java
// Before
MessageParam message = MessageParam.builder()
    .role(MessageParam.Role.USER)
    .content("Hello, Claude")
    .build();

// After
MessageParam message = MessageParam.ofUser("Hello, Claude");
```

Several common calls stay untouched. Passing a `String` to `addUserMessage`, `addAssistantMessage` or `addSystemMessage` works as in v2. So does handing `addMessage` a `Message` or a `MessageParam`, and `Message.toParam()` is also unchanged.